**`client.beta().tunnels()`: managing tunnels in the Anthropic Rust SDK**

`client.beta().tunnels()` is the Anthropic Rust SDK's beta accessor for tunnel resources. Four of its methods act on the tunnel itself: `create`, `retrieve`, `list` and `archive`. When awaited, `list` returns `Page<BetaTunnel>` and the other three return `BetaTunnel`. No `update` method and no `delete` method exist for tunnels.

```text
create(TunnelCreateParams)      POST /v1/tunnels                      -> BetaTunnel
retrieve(TunnelRetrieveParams)  GET  /v1/tunnels/{tunnel_id}          -> BetaTunnel
list(TunnelListParams)          GET  /v1/tunnels                      -> Page<BetaTunnel>
archive(TunnelArchiveParams)    POST /v1/tunnels/{tunnel_id}/archive  -> BetaTunnel
```